**Can people launch my MCP App in Claude without typing a prompt first?**

*I built a remote connector, and its MCP App renders fine in Claude. Users still have to ask Claude to open it every time. Is there a direct way in?*

Yes, and it's called a global entry point. A global entry point is a mark that you put on one of your connector's tools. Once a tool carries it, Claude can list your MCP App on the Artifacts page at claude.ai/artifacts, where people open the app directly and can pin it to the sidebar.

The feature is meant for developers of a remote connector whose MCP App already renders in Claude. Access also depends on the organization, the connector type (Verified or custom) and the user having the unified Claude experience.